`summary.test`, `summary.val` and `summary.train` are optional `SplitScore` values in the hillclimb `state.json` used by Claude Platform's eval report tooling. `test` is the headline score and is shown with CI (confidence interval) bars. `summary.headline_metric` gives the id of the metric over which the three were computed, and it also titles the score-by-split chart.

```ts
summary?: {
  headline_metric?: string,
  test?:  SplitScore,
  val?:   SplitScore,
  train?: SplitScore,
}
```